# Questions about MCP tokens in Claude Desktop on 3P

These answers cover two booleans, `oauth.appendOfflineAccess` and `oauth.omitResource`, in a remote (`http` or `sse`) `managedMcpServers` entry that uses Bring your own client OAuth.

**Must `appendOfflineAccess` be on to get a refresh token?**
Usually not. The `offline_access` scope is what requests a refresh token, and browser sign-in adds it whenever the identity provider lists it in `scopes_supported`. Most entries leave the setting unset, and entries for Google should.

**When is On useful?**
On requests `offline_access` even when the provider does not list it. Entries that set `authorizationUrl` and `tokenUrl` are the notable case, because the app reads no `scopes_supported` list for them. Use On there if the provider accepts the scope. Set `scope` as well, since the app adds nothing when neither `scope` nor the MCP server names a scope.

**Does Off prevent `offline_access` from being requested?**
No. Browser sign-in still adds it when the provider lists it. The single effect of Off is that the app stops asking Google for a refresh token.

**What ties a token to one MCP server?**
The OAuth `resource` parameter does. By default, sign-in fills it with the URL that the server publishes.

**Why might a provider reject it?**
Microsoft Entra ID returns `AADSTS9010010` when that URL is not an Application ID URI in the tenant.

**Is `omitResource` a sensible default?**
No. It drops the `resource` parameter and is meant only for providers that reject it. Afterward `scope` alone decides which API the token is for. If `scope` names some other app, it is accepted, and the MCP server is handed a token intended for that app. Verify that the scope names the server's own app.